**A blank advice panel after switching advisors**

An app that displays the advisor's guidance shows an empty panel once its advisor changes from Claude Opus 4.8 to Claude Opus 5.6. The consultation through the Claude API's advisor tool (beta) may well have succeeded. The code reads `.text` from the `advisor_tool_result` block's `content` without checking its type, and Claude Opus 5.6 encrypts its advice. The payload cannot be shown or read; replaying it, by sending the block back in `messages` on the next turn, is the only use. It is stored in the field `encrypted_content`.